**Q: What happens if I attach a user profile to a Workspace in the Claude API? I'd like to try it and remove the profile later if it gets in the way.**

You won't be able to remove it. The optional `user_profile_id` parameter of Create Workspace (`POST /v1/organizations/workspaces`, beta organization API) takes the ID of a user profile to attach to the Workspace. From then on, every inference request through the Workspace must name that user profile. The API rejects a request that names no profile or a different one.

```json
{
  "name": "Profile trial",
  "user_profile_id": "<your user profile ID>"
}
```

The profile can't be replaced or removed later, and it can't be deleted until every Workspace that has it is archived.